Two eval cases for a Claude-based product can both produce low scores for very different reasons. In one, the task is clear and solving it is hard. In the other, the model must first untangle a cryptic prompt, so the result measures prompt-deciphering. Only the first kind is sound. The second should be restated plainly, with any hardness left in the underlying task. The audit check that separates them is titled "Difficulty comes from the problem, not the prompt."